# Decision guide: tier, gate or add OAuth on an authless MCP server

An authless hosted MCP server cannot identify individual users, since there is no token and the stateless transport provides no session ID. The abuse-protection reference in the `build-mcp-app` skill, part of Anthropic's `mcp-server-dev` plugin, gives guidance that sorts into three questions.

**Does the server need true per-user limits?** IP addresses give only a partial answer. Claude Desktop, Claude Code and other hosts connect straight from the user's machine, so limiting by IP works for them. Users of claude.ai all pass through Anthropic's egress addresses, and the server can cap that pool only as a whole. If real per-user limits matter, the reference calls that the trigger to add OAuth.

**Is serving only claude.ai an explicit goal?** Only in that case does the reference leave room for gating, which means hard-allowlisting Anthropic's ranges (`160.79.104.0/21`, `153.61.216.0/21` and `2607:6bc0::/48`) and blocking everything else. It treats this as a product decision because of who gets excluded: Claude Desktop, Claude Code and every other MCP host arrive from outside those ranges and would be locked out.

**Is the answer to both questions no?** Then the server stays authless and open to all hosts, and it uses the ranges to tier its rate limits. Tiering means that requests from Anthropic's ranges draw on one shared allowance while each other address receives its own.